A `404` from a request that writes Claude Code managed settings through the Claude API can mean that beta access is missing. Two conditions cause it: the request lacks the header `anthropic-beta: ce-claude-code-managed-settings-2026-10-06`, or the calling organization is not enabled for the beta. These rules apply to the Claude Code Managed Settings API, which is in beta and limited to Claude Enterprise organizations. The beta header is required on each request, not just the first one.